`handle-no-shows` is a skill in Appointment Booking for GoHighLevel, a MakeBox plugin in the Claude marketplace. It lists GoHighLevel customers who missed their appointment, notes who came and who did not, and writes a message to rebook them. Its description points to questions about no-shows, missed appointments and who did not come as the cases for using it.